A developer registers a vault credential with `mcp_server_url` of `https://mcp.example.com/v1`, but the agent declares its Model Context Protocol (MCP) server at `https://mcp.example.com/v2`. Claude Managed Agents (beta) treats these as a mismatch because the paths differ. The outcome would be the same for `https://eu.mcp.example.com/v1` (another subdomain) or `https://mcp.example.com:8443/v1` (a non-default port). Lacking a match, the session tries to connect without authentication. Should the server demand authentication, the resulting `session.error` event has the error type `mcp_authentication_failed_error`.